The number of improvers affects how self-improvement loops should be organized: with only a handful, each can have its own loop, while a hundred of them ought to share. Improvers here are scheduled agents that refine other agents' skill files from human feedback. Between a single loop and one for every agent lies a middle design, in which whatever the agents have in common goes into a templated base loop and domain-specific weights are added to it. The Warp team recommends this middle design.